**Holding a fleet on one tested version**

A desktop engineer at a manufacturer tests every application release before staff receive it, and he wants Claude to stop replacing itself with newer builds in between.

By default, Claude Desktop on third-party (3P) checks Anthropic's update feed and downloads new builds. The managed-configuration key `disableAutoUpdates` changes that. Set to `true` (the default is `false`), it makes the app never check for or download updates, so his IT team must redistribute each new build itself.

Two details affect his plan. Automatic plugin updates in local Code sessions also stop, unless a user sets Claude Code's `FORCE_AUTOUPDATE_PLUGINS` variable. The key also has no effect on `apt` updates on Linux: where the standard `claude-desktop` package added Anthropic's apt repository, new versions still arrive through `apt upgrade`, and those updates have to be turned off on the device.